**Q: Am I right that Coinversa Pulse can look at one specific wallet, not just whole markets?**

Yes. With the Coinversa Pulse plugin connected, you can ask Claude to profile any Hyperliquid wallet. The listing's example prompt reads: "Profile any wallet: PnL, win rate, biggest wins and losses, drawdown." So a single-wallet profile can include its profit and loss (PnL), its win rate, its largest winning and losing results, and its drawdown. This fits the plugin's broader claim that it tracks every wallet on Hyperliquid and holds full trading history with PnL, which is the material a profile like this draws on.